**Start from allow and flip to deny, or the reverse?**

I'm wiring up confirmations for paused tool calls in Claude Managed Agents with Go. Which value should my result variable begin with?

**Begin with deny.** The pattern is deny by default: the variable is initialized to the deny constant and changes to allow only when your approval check passes. Here `current` is the event from `stream.Current()` whose `EvaluatedPermission` was ask, and `approve` is a function you write that returns a `bool`:

```go
result := anthropic.BetaManagedAgentsUserToolConfirmationEventParamsResultDeny
if approve(current) {
    result = anthropic.BetaManagedAgentsUserToolConfirmationEventParamsResultAllow
}
```

With this shape, every path on which `approve` doesn't return true produces a denial. The value then goes in the `Result` field of `anthropic.BetaManagedAgentsUserToolConfirmationEventParams`, which you send with `client.Beta.Sessions.Events.Send`.